The `## Dashboards` block on the Open work page is where the Claude for Manufacturing plugin stores each live dashboard's URL, one line per dashboard:

```
## Dashboards
- Fairview: Operations Command Center — https://claude.ai/artifact/…
- Fairview: Quality Register — https://claude.ai/artifact/…
```

The URL does not go in the `## Plant context` block, because changing that block takes two turns and an approval, which an unattended run cannot do. As a pointer to the user's own page rather than plant configuration, the line is written without an approval gate.